Hana's TypeScript service calls Claude Code through the SDK's `query()` function and stops reading as soon as it has the message it needs. She wrote a cron job to sweep up leftover processes and temporary files after these early exits.

Claude Code 2.1.101 (April 10, 2026) improved SDK `query()` to do that cleanup itself. It cleaned up its subprocess and temp files in two cases: when the consumer, the code reading the results, used `break` to leave a `for await` loop, and when it used `await using`.

Her loop had this form, with the arguments left out and `isWhatINeed` being her own helper:

```typescript
for await (const message of query(/* ... */)) {
  if (isWhatINeed(message)) break;
}
```

From 2.1.101, that `break` triggered the cleanup.